A program officer at a community foundation reads renewal requests and wishes more grantees could say which of their efforts pays off best. She looks for a nonprofit trying to measure that. Montgomery County Food Bank in Texas set out such plans in Anthropic's case study. The team intended to extend its Claude work in the following months. The food bank was adding a GPS routing system that year, and President and CEO Scott Burns planned to use Claude Fable on the strategic plan he aimed to finish by year end. He wanted an estimated return for every fundraising and program effort so he could direct resources to where they reach the most neighbors. These were plans rather than finished results. Burns was, however, already running comparisons event by event to decide where staff time returns the most.